Workspaces, the subdivisions of a Claude Console organization, confine each request to Claude: the request runs in one workspace, and the files and batches that it creates stay in that workspace. The rule holds whichever Developer API key makes the call. A Developer API key, the kind of key that calls Claude, may work in one workspace or several, yet any single request still runs in only one.